**Q: Since we reach Claude through Google Cloud, every settings change in the Claude Console lands in Cloud Audit Logs, right? A teammate swapped a workspace's storage setting and I can't find the entry.**

Some changes never appear there. On Claude Models on Google Cloud (Anthropic managed), Cloud Audit Logs leaves out these edits made on the Claude Console's Data retention page:

- changes to storage destinations
- changes to the policy for new workspaces
- changes to a workspace's storage, its key, or its Anthropic Human Review setting

Your teammate's edit falls under the third item, so the missing entry is expected. This matters when setting up Enterprise Frontier Safeguards (in beta), because adding the bucket and choosing a workspace's storage and key can all happen on that page.